**Q: I tried to trigger my Claude Managed Agents deployment by hand and got a 405. What's wrong, and how do I pause it or check failed runs?**

A curl command with no body defaults to GET, which returns 405 on the manual-run endpoint. Anthropic's launch-your-agent skill uses an explicit `-X POST` with an empty JSON body, which creates a session immediately. `$BASE` is `https://api.anthropic.com/v1` and `H` holds the request headers.

```bash
curl -X POST -d '{}' "$BASE/deployments/$DEPLOYMENT_ID/run?beta=true" "${H[@]}"
```

Run history is at `GET /v1/deployment_runs?deployment_id=...&has_error=true`. To pause, unpause or archive the deployment, send `POST /v1/deployments/$DEPLOYMENT_ID/{pause|unpause|archive}?beta=true`, choosing one of the three actions.